Before you can start your own server and run a first session on it, your organization needs access to the software for hosting the Claude Managed Agents service in a cloud account or an on-premise data center. The way to request that access is to get in touch with your Anthropic account team. The thing to ask for is the self-hosted Claude Managed Agents download.